**Lowering effort once the hard part is done**

After a migration plan is settled, an agent on Claude Opus 5.5 may need less effort for the routine edits that follow. Changing effort at the top level of the Claude API request would cost it the cached conversation. The agent can leave that setting alone, send the beta header `mid-conversation-output-config-2026-07-01`, and append a system message that has no content and names the new level:

```json
{"role": "system", "content": [], "output_config": {"effort": ...}}
```

Everything before this message stays the same, so the prompt cache is preserved. Only some Claude models accept this mid-conversation effort message, and Opus 5.5 is one of them.